Credentials need a home in any agent system, and they change over time: a new one gets added, an old one gets rotated, an OAuth credential gets refreshed. Claude Managed Agents assigns this work to vaults, which are created by the developer and can later be archived. Anyone sketching the architecture of Claude Managed Agents ends up with four pieces: agents, sessions, environments and, for credentials, vaults.